# Troubleshooting: Claude acts as if a running async call already finished

**Applies to:** async tools on the Claude Messages API, where you answer a slow call with a `tool_result` that has `status: "running"` and send the outcome afterward.

**Symptom:** You haven't sent the final result, yet Claude reports an outcome for the call or moves on to a risky step.

**Likely cause:** Other text in the conversation resembled the result. Async tools let a result show up long after its call, which makes it easier for injected text to pose as that result. One route is a `user` message that holds outside text, such as a message that your application relayed or a log that the user pasted. While a call is running, Claude sometimes takes that text as the call's result. This happens even if you only ever deliver results in `tool_result` blocks.

**What to change for relayed text:** Have your code state where the text came from. Don't send the text alone as its own `user` message.

**What to change for the risky step:** Enforce the approval or check in your code. Claude's interpretation of relayed or pasted text isn't a dependable way to hold back a deploy, refund or payment.

**A related mistake on the application side:** After Claude ends its turn, you can send a `user` message made up only of late results, meaning results sent after the running one. The role is `user`, but your application wrote it. If your logic treats any `user` message as consent, fix that logic: such a message doesn't approve a risky call in Claude's next response.